Home inspectors upload photos to an assistant that drafts their reports, and a camera tool adds more. To hold request size down, the app swaps older photos for the text "[photo omitted]" and shrinks others. Claude's earlier reasoning then fails verification.

On the Claude API, preserved thinking requires the conversation before a replayed `thinking` block to be unchanged. Dropping, downsizing or substituting a placeholder for images or documents in earlier turns is an edit, reported as pattern `media_stripped` with kind `blocks_removed` or `blocks_modified`.

Two changes address it. Downscale at ingestion, so an image has its final size before its first send. And when a tool produces an image, return it inside that tool's `tool_result`, because server-side context editing can then clear it later without the client rewriting stored turns.